**Splitting submission and collection into two Ruby jobs**

*I figured a Claude Message Batch finishes in a minute or two, so one script could hold everything in memory. A colleague wants separate submit and collect jobs. If we do that, what has to be passed between them?*

Your colleague's caution is justified, because a Message Batch can take up to 24 hours. The value to pass along is the batch ID. In the Claude Ruby SDK, `client.messages.batches.create` returns an object whose `id` you should store as soon as you have it. The later job uses that one value for each follow-up call:

```ruby
batch_id = batch.id # store this

client.messages.batches.retrieve(batch_id)          # check status
client.messages.batches.results_streaming(batch_id) # read output
client.messages.batches.cancel(batch_id)            # stop the batch
```